A management consultant sits through six dense client sessions in a week. On Friday she needs to find what the operations director said about warehouse delays, and her team is proposing yet another call just to go over the last one.

Otter, an AI Meeting Assistant with features powered by Claude, addresses both problems. According to Anthropic's case study on Otter, individual users such as product managers, researchers and consultants can instantly surface insights from information-dense meetings through natural language queries, meaning questions asked in ordinary words. This saves significant time in information retrieval and meeting follow-up.

On the extra call, Richard Tasker, Otter's Director of Product Management, explained: "Having meetings summarized and actions identified removes that legwork. You don't have to have that next meeting to recap what you discussed last time."